Dana runs operations for an in-house legal team and wants every drafted reply to look the same, so that attorneys can scan it fast. The `/legal-response` skill in Anthropic's Legal Productivity Plugin (GitHub repository anthropics/knowledge-work-plugins) drafts replies to common legal inquiries from templates and prescribes one layout:

```
## Generated Response: [Inquiry Type]

**To**: [recipient]
**Subject**: [subject line]

---

[Response body]

---

### Escalation Check
[Confirmation that no escalation triggers were detected, OR flagged triggers with recommendations]

### Follow-Up Actions
1. [Post-send actions]
2. [Calendar reminders to set]
3. [Tracking or logging requirements]
```

The heading names the inquiry type, the To and Subject lines come next, and the response body sits between two rules. Dana's reviewers find the Escalation Check and then the Follow-Up Actions below the body. The plugin does not provide legal advice, and qualified legal professionals should review drafts before sending.